`mcp-client-2025-11-20` is the value that Anthropic's basic Python example for the MCP connector passes in `betas`. It differs from `mcp-client-2026-11-21`, which the feature's metadata gives as the beta header. A third value, `mcp-client-2025-04-04`, belongs to the previous version of the feature and is deprecated. The MCP connector is the beta feature that connects Claude's Messages API to remote Model Context Protocol (MCP) servers.

```python
betas=["mcp-client-2025-11-20"]
```